A first-year ninth-grade teacher knows which standard she has to cover on Thursday but has not picked anything for students to read. She also wants to be able to tell her own choices from the assistant's when her mentor looks over the plan.

The `k12-lesson-plan-creation` skill in Claude for Teachers handles this through the anchor text, the text that an English language arts (ELA) lesson is built around. Claude is told to note whether the teacher has specified one. If not, it selects a text appropriate to the grade and standard, either from training knowledge or from the lesson-materials call to the Learning Commons Knowledge Graph, described in `learning-commons-kg.md`.

Claude must flag its own selection in Section 1 of the lesson as [suggested]. That label shows the teacher and her mentor that the text was Claude's pick.